The Activity tab is the log inside the lightweight CRM that the crm-autopilot skill, in Anthropic's Small Business plugin, has Claude keep for owners with no CRM. Its columns are Date (when it happened, not when it was logged), Type (email, call, meeting or note), Contact, Deal, Summary (three to five lines) and Next step set (yes or no). The tab is append-only, and Claude is told never to edit history, because this is the record the owner relies on when they cannot remember what was agreed.